The Docker demo in Anthropic's claude-quickstarts repository, found at `managed-agents/self-hosted-sandboxes/docker`, runs managed-agent sessions on hardware the user controls. It has two layers. On the host, `ant beta:worker poll` watches a self-hosted environment, which acts as a work queue rather than a sandbox template. Each time the poller claims a session, its `--on-work` script launches a short-lived Docker container for that session, and the container's entrypoint is `ant beta:worker run`.

```sh
ant beta:worker poll --on-work on-work.sh   # host
ant beta:worker run                         # container entrypoint
```